**What is NightVision, in the security-testing sense?**

NightVision is a security testing platform that looks for exploitable vulnerabilities in web applications and REST APIs. It is described as a white-box-assisted DAST and API Discovery platform, where DAST stands for Dynamic Application Security Testing. The two halves of that description cover scanning applications for vulnerabilities and discovering their APIs. A NightVision plugin is listed in the Claude plugin marketplace, and it brings the platform's security scanning capabilities into a development workflow.